`audience`, inside the `match` block of an Anthropic federation rule, must be exactly equal to the `aud` claim of the Microsoft Entra token presented to the Claude API. A federation rule decides which tokens can be exchanged under Workload Identity Federation. For v2.0 Entra tokens, the right value is the client ID of the app registration that represents the Claude API audience in your tenant, shown here as `<APP_ID>`:

```json
"match": {
  "audience": "<APP_ID>",
  "claims": {
    "oid": "9f8e7d6c-1a2b-3c4d-5e6f-...",
    "tid": "<TENANT_ID>"
  }
}
```